# Checks before Claude Code writes, runs git or accepts an approval (2.1.314)

Claude Code 2.1.314, released October 30, 2026, changed four places where the program stops before acting. They differ in whether it refuses, asks or verifies.

**A refusal.** The release added the setting `permissions.blockWritesOutsideWorkingDirectories`. Under it, three tools (Write, Edit and NotebookEdit) refuse any path that lies outside the working directories. The refusal holds in every permission mode, so switching modes does not lift it.

**A question.** An organization's server-managed settings have a local copy on the machine. Claude's file tools already asked before editing the user's own settings files, and 2.1.314 extended that treatment to the local copy of the server-managed settings. An edit there became something Claude Code asks about first.

**A verification.** The slash command `/ultrareview` was changed to check workspace trust before it runs git. The command-line form, `claude ultrareview`, already made that check, and the release brought the slash command in line with it.

**A limit on the user's own approval.** The review tab in `/permissions` took the name Recently blocked in this release. It began refusing to approve a call that the user can't read in full, and a call that the terminal is too short to show counts as one of those. The tab's footer also started stating what Esc will do with the rows that the user has marked.

The first change is a setting that was new in 2.1.314. The other three altered the behavior of tools, a command and a tab that already existed.